`startShareScreen(canvas)` and `stopShareScreen()` are the media stream methods that begin and end screen sharing in the Zoom Video SDK for Web. Receiving someone else's share is event-driven. The Zoom plugin's video-sdk/web skill listens for `active-share-change`, calls `startShareView(canvas, payload.userId)` when `payload.state` is `'Active'`, and calls `stopShareView()` for any other state.

```javascript
// Start sharing
await stream.startShareScreen(canvas);

// Stop sharing
await stream.stopShareScreen();

// Receive share
client.on('active-share-change', async (payload) => {
  if (payload.state === 'Active') {
    await stream.startShareView(canvas, payload.userId);
  } else {
    await stream.stopShareView();
  }
});
```